**I always add `-r` to my `ant` commands out of habit. Should I keep it when I'm following a live `stream` at my terminal?**

Drop it for that case. To see the events of a live `stream` command in the Anthropic CLI (`ant`) as they arrive, pass `--format yaml` and leave off `-r` (`--raw-output`, the flag that prints string results without quotes).

Setting the format explicitly also matters on older releases: before `ant` 2.17.0, `stream` at a terminal with no `--format` opens the interactive `explore` TUI. Keep `yaml` for watching with your own eyes. A script that parses a stream should read `jsonl`, because the `yaml` form of lists and streams changes in `ant` 2.17.0 to one YAML list.